**From memory, the `anthropic` Python library sends everything over `httpx` and that's that. Still right? My async workers could use more throughput.**

The default HTTP backend of the Anthropic Python SDK is `httpx2`, and it can be replaced. For better async performance and concurrency, switch to the `aiohttp` backend. Install the extra with `pip install "anthropic[aiohttp]"`, import `DefaultAioHttpClient` from `anthropic`, and pass an instance as `http_client` to `AsyncAnthropic`, the asynchronous client, opened with `async with`:

```python
import asyncio
from anthropic import AsyncAnthropic, DefaultAioHttpClient


async def main() -> None:
    async with AsyncAnthropic(http_client=DefaultAioHttpClient()) as client:
        message = await client.messages.create(
            max_tokens=1024,
            messages=[{"role": "user", "content": "Define latency briefly."}],
            model="claude-opus-5-6",
        )
        print(message.content)


asyncio.run(main())
```

The `messages.create` call itself is written as it is with the default backend.